**Q: I cloned anthropics/commerce-agents and I'm lost. Where does the shopping agent actually run its turns if I'm using the Messages API?**

Look in `shopping-agent/runtime-messages-api`, which is the Python package `shopping_agent_runtime`. That directory implements the shopping agent's turn loop on the Messages API. Its module `orchestrator.py` holds the `ShoppingAgent` class, including the constructor, the `stream_turn` method and the `update_memory` method.

The repository's four example APIs are host applications built around that class, meaning they are the programs that call `ShoppingAgent` and render what it yields. To see how a host wraps it, open `examples/demo_common/storefront.py`. The shopping agent itself is the customer-facing one of the repository's two agents, the one a business embeds in its app.